Sharing a screen with a teammate, Gustavo notices a ruled box with a star in the Claude Code conversation, sitting next to a newly added API endpoint. He asks what it is and how much reading it adds.

It is an `Insight` block, produced by the Explanatory output style, a built-in set of session-wide instructions that has Claude explain the choices behind its code. A block is headed `★ Insight` and carries two or three points about the codebase or the code Claude wrote. One written after adding an endpoint looks like this:

```text
★ Insight ─────────────────────────────────────
- Every route in this repo goes through the withAuth wrapper, so the new endpoint gets session checks without its own middleware.
- Rate limits are set per route in limits.ts, which is why this change adds an entry there rather than a global default.
─────────────────────────────────────────────────
```

Gustavo can get them by choosing Explanatory under **Output style** in `/config`.